**Q: Stuck on a TypeScript version before 5.2, Agent SDK 0.2.x. How do I close a V2 session?**

Close it by hand. Declare the session with an ordinary `const`, use it, and call `session.close()` afterward:

```typescript
import { unstable_v2_createSession } from "@anthropic-ai/claude-agent-sdk";

const session = unstable_v2_createSession({
  model: "claude-opus-4-7"
});
// ... use the session ...
session.close();
```

The automatic alternative, `await using`, requires TypeScript 5.2+, so manual cleanup is the right choice for your setup. It also suits anyone who runs into compatibility issues with `await using`. This snippet shows only the cleanup and sends no message, so running it prints nothing.

All of this applies to the V2 session API of the TypeScript Agent SDK, which is unsupported and was removed in 0.3.142. Code on that version or later uses `query()`.